**Which `from` values does the transparency log consistency endpoint accept? And why did I get a proof with nothing in it?**

On `GET /v1/compliance/transparency_log/consistency`, part of the Access Transparency transparency log (beta) in the Compliance API, the valid range for `from` runs from 1 through the tree size of the latest checkpoint, inclusive. Anything below 1 or above that size gets a `400`.

An empty proof is the expected result at the top of the range, when `from` matches the latest tree size. If the latest signed checkpoint has tree size 1207, then `from=1207` yields the empty proof, while `from=0` and `from=1208` both fail with `400`.